**WeWeb plugin: styling and design tools**

WeWeb, a Claude marketplace plugin for building WeWeb projects using Claude, includes these styling and design tools in its listing:

```
createClass
createDesignSystemClass
createDesignSystemTokens
changeDefaultTheme
activateIconSet
checkIconNames
```

Judging by their names, the first creates a class, the next two create design system classes and tokens, `changeDefaultTheme` changes the default theme, and the last two deal with icons by activating an icon set and checking icon names.